"Bot as Host" is a session creation pattern for Zoom Video SDK described in the authorization reference of the partner-built Zoom plugin for Claude. A bot joins with the JWT claim `role_type: 1`, becomes host and creates the session. User A joins with `role_type: 1` and becomes co-host. The bot leaves, and User A remains co-host and can end the session. User B joins with `role_type: 0` as a participant. The pattern avoids race conditions from runtime host assignment.

```javascript
generateJWT(key, secret, sessionName, 1, 'SessionBot');    // Bot: host
generateJWT(key, secret, sessionName, 1, 'Advisor');       // Advisor: co-host
generateJWT(key, secret, sessionName, 0, 'Customer');      // Customer: participant
```